A hookify rule file has two parts: YAML frontmatter holding the settings, and a markdown body holding the message displayed on a match. In one example from the hookify plugin (GitHub repository anthropics/claude-plugins-official), the frontmatter switches the rule on with `enabled: true`, sets `event: file` and `action: warn`, and supplies a `conditions` list.

```yaml
name: warn-sensitive-files
enabled: true
event: file
action: warn
conditions:
  - field: file_path
    operator: regex_match
    pattern: \.env$|\.env\.|credentials|secrets
```

As the `name` field shows, this example is the rule `warn-sensitive-files`.